An operations dashboard has a chat panel, and its developer wants to hand Claude a database tool only after the first question arrives. The Messages API beta for inline tool definitions does this. With the Python SDK on the Claude API, send the `inline-tools-2026-09-15` header, keep at least one non-deferred tool in `tools`, and append a system message containing the definition:

```python
client = anthropic.Anthropic()

response = client.beta.messages.create(
    model="claude-opus-5-6",
    max_tokens=1024,
    betas=["inline-tools-2026-09-15"],
    tools=[{
        "name": "get_weather",
        "description": "Get the current weather for a location.",
        "input_schema": {
            "type": "object",
            "properties": {"location": {"type": "string", "description": "City name"}},
            "required": ["location"],
        },
    }],
    messages=[
        {"role": "user", "content": "How many orders shipped yesterday?"},
        {"role": "system", "content": [{
            "type": "tool_addition",
            "tool": {
                "type": "tool_definition",
                "definition": {
                    "name": "db_query",
                    "description": "Run a read-only SQL query against the analytics database.",
                    "input_schema": {
                        "type": "object",
                        "properties": {"sql": {"type": "string"}},
                        "required": ["sql"],
                    },
                },
            },
        }]},
    ],
)
```

From that position onward, `claude-opus-5-6` can call `db_query` just as it calls a tool declared in `tools`. A call appears as a `tool_use` block with the tool's `name` and `input`.